**I'm in my company's new Claude organization, the one set up through the Enterprise Admin Console, but I'm also still in an older team organization. Claude Desktop opened in the old one and asked me to "Switch and restart." If I click "Not now," am I stuck there?**

No, you can still move later. When you belong both to an organization that uses the Enterprise Admin Console and to a Claude organization that doesn't, Claude Desktop opens in the one that doesn't and shows two choices: **Switch and restart** and **Not now**. Picking **Not now** means that device won't ask you again, so don't wait for the prompt to come back. When you're ready, open the account menu and switch to the company organization from there.